Eager to share good news, the developer of a Claude-based greeting-card verse writer posts "we're up!" while the test batch is still running. An hour later the finished numbers show a small drop.

An eval hill-climb, which improves a Claude app by rerunning a fixed eval after each change, has a rule for this: a round's score is not reported until every case has landed, because a partial read can show a sign that flips when the batch finishes. If a mid-run figure cannot be avoided, it is flagged as `N/total`, with the completed and total case counts filled in.

Once the round is complete, the chat update is a one-line headline in this form:

```
v3 test 0.71 -> 0.74, change: <one line>
```

It names the variant, the test score before and after, and the change that was made.